A grant-finding assistant for small charities follows links on funder websites. Claude sometimes asks for `example.org/grants` with no prefix, and once asked for a `file:` address. The developer's handler passed both straight to the browser.

The `navigate` member of the browser use tool (`browser_toolset_20260801`, a toolset on the Claude API whose calls your application executes) defines how to treat these. It takes `url` and an optional `tab_id`. The `url` is an `http` or `https` address, or one of the history keywords `"back"`, `"forward"`, and `"reload"`:

```json
{ "url": "back" }
```

The handler should read a URL with no scheme as `https://` and answer every other scheme with an error result. The API doesn't filter URLs, so check the scheme with a URL parser. On success, return a short acknowledgment, and add a `browser_state` block when the tab's URL or title changed.